**Restraint language and the advisor nudge**

Restraint language is system prompt wording that tells an executor model to use its advisor model sparingly, for example "reserve the advisor for genuine uncertainty". It clashes with the mid-conversation nudge, the user message that reminds an executor to call the advisor tool (beta on the Claude Messages API, header `advisor-tool-2026-03-01`). One instruction discourages calls while the other prompts one. When the system prompt already includes such wording, skip the nudge entirely.